Lapsed customers already delete generic "we miss you" emails, so a message meant to bring one back needs a concrete hook. That could be the item the person purchased, the repair that was made, or the time of year their equipment is serviced. Writing a single message for each customer around such a detail is how the review-reputation skill in Anthropic's Small Business plugin approaches win-backs.